A publishing group runs two Claude Enterprise organizations, one for books and one for magazines. A backend developer wants a single weekly report of staff progress in Anthropic's Claude courses and hopes one credential can cover both.

One key won't do. Listing Claude Academy enrollments (each a member's record in one course) through the Admin API takes an Enterprise Admin API key with the `read:academy` scope, and such a key reads only the organization it was created in. The report needs one key per organization.

Each key comes from that organization's primary owner, who creates it in claude.ai. Editing an admin key that already exists isn't an option, since `read:academy` can't be added afterwards; the owner includes the scope when creating a new key. Neither organization can have HIPAA readiness enabled, because the endpoint isn't available in that case.